**Q: How do I know when my startup is done with the Scale stage?**

Anthropic's Founder's Playbook describes the exit from Scale as a threshold event, not a single milestone. The threshold is that the company is sustainable even as the founder is, increasingly, not directly running day-to-day operations. By then, according to the guide, the company has demonstrated systematic growth and has built organizational governance and compliance infrastructure that satisfies the most demanding external reviewers. It also has a solid answer to this question: "If a well-funded incumbent copied your product today, would your users stay?"